To record three and a half hours of work against a Jira Cloud issue, a client sends the duration, the start time and a note. The duration goes in `timeSpent` as "3h 30m", or in `timeSpentSeconds` as an alternative. The start goes in `started`, formatted like `2025-06-01T10:00:00.000+0000`. The note goes in `comment` as an Atlassian Document Format tree. The jira-api skill in Anthropic's claude-tag-plugins repository documents the endpoint for this as `POST /rest/api/3/issue/{keyOrId}/worklog`.

```json
{"timeSpent":"3h 30m","started":"2025-06-01T10:00:00.000+0000",
 "comment":{"type":"doc","version":1,"content":[
   {"type":"paragraph","content":[{"type":"text","text":"Plain text "}]}]}}
```